A skill can fail to load in the Claude Office add-in even though `curl` fetches it, its presigned URL has a valid signature and the object is in place. The `curl` result is misleading, as that tool ignores CORS while the add-in's browser enforces it. Presigning covers authentication only. What is missing is a CORS configuration on the bucket that serves the file, and that is where CORS lives for every `skills[].url`.